**Q: Some of the MCP servers my client connects to are older, and their tool results have no `resultType`. Should I reject those as malformed?**

Accept them. The `resultType` field of a `CallToolResult`, the result of a `tools/call` request, tells the client how to parse the result object. Servers implementing Model Context Protocol (MCP) version 2026-07-28 MUST include it, for example as `"resultType": "complete"`.

Servers built on an earlier protocol version don't send the field, and the 2026-07-28 specification has a backward-compatibility rule for that case: a client receiving such a result MUST treat the absent `resultType` as `"complete"`. That allowance applies to results from servers on earlier versions. A server implementing 2026-07-28 has no option to omit the field.